**Q: Can I have Claude approve pull requests, or fail them outright, from our Claude Approvals policy?**

You can do either. In `.claude/approvals.yml`, each rule's `verdict` map sets what Claude does and who has to approve. The `claude` field takes three values:

- `approves`: Claude can post an approving review once the **Claude Approvals** check passes. This happens only if every rule that applies says `approves` and every changed file is covered.
- `comments`: Claude withholds its approval.
- `blocks`: the check fails. Leave out the `seats` key with this value.

```yaml
  - purpose: "One approval, then Claude approves."
    paths: ["docs/**"]
    verdict: { claude: approves, seats: 1 }
```

If the same pull request also changes a file where another applicable rule says `comments`, Claude doesn't approve.